**dd-checklist: sector-specific additions**

The dd-checklist skill, in the private-equity plugin of Anthropic's anthropics/financial-services repository, tells Claude to add diligence items automatically according to the target's sector:

- Software/SaaS: ARR (annual recurring revenue) quality, cohort analysis, hosting costs, SOC2
- Healthcare: regulatory approvals, reimbursement risk, payor mix
- Industrial: equipment condition, environmental remediation, safety record
- Financial services: regulatory capital, compliance history, credit quality
- Consumer: brand health, channel mix, seasonality, inventory management